After a refactor of its request code, a travel-itinerary builder finds a tour operator's Claude usage charged to the builder's own organization. The logs show that each request still names the tour operator correctly.

The product uses Linked billing (beta on the Claude API), where a request from the app's operator service account carries two separate pieces. The `anthropic-user-profile-id` header names the linked customer's user profile, the record that stands for that customer. The body's `billing_policy` field settles who pays. The refactor dropped the field, and a request with the header but no `billing_policy` is paid by the developer. Restoring it fixes the charge:

```json
"billing_policy": { "bill_to": "user_profile" }
```

Requests with this field need the beta header value `user-profiles-billing-2026-10-01`. The developer-pays route isn't open to everyone: an organization that Anthropic has limited to billing customers can't pay for requests itself.